`offline_access` changes how far a revocation reaches in signing in with Claude, a Beta Service. When the sign-in included this scope, a sign-in connection exists between the person and the app. Revoking its newest refresh token, or the access token issued with that refresh token, ends the connection along with all of its access and refresh tokens. When the scope was left out, there is no connection: the access token that the app sends is the only thing ended, and the response's `revoked_connection_ids` is empty.